**What RAG does for Claude**

Retrieval-augmented generation (RAG) lets Claude answer questions based on a developer's specific documents rather than just its general training knowledge. The pipeline finds the chunk of document text most relevant to a user's question and includes it in the prompt. RAG therefore fits applications in which the answers need to come from those documents. The Claude Academy course on Claude with Google Cloud's Vertex AI illustrates it with a document that has a medical research part and a software engineering part.